**Denodo MCP Connector login options?**

Three authentication modes are supported by the Denodo MCP Connector, the extension that links Claude Desktop to a Denodo MCP Server. The first is Basic Auth, where you supply a username and password. The second is an OAuth bearer token, where you paste a static JWT and can optionally have it refreshed automatically through a refresh token grant. The third is the OAuth Authorization Code flow, in which a browser window opens for you to log in and the connector handles token refresh silently from then on. Two of the three modes are therefore OAuth-based, and one relies on a plain username and password.